Thirteen virtual methods are required by the custom UI interface of the Zoom Meeting SDK for Windows, and they are listed in `references/interface-methods.md`. A developer building such a UI also picks between an SDK-rendered approach and a self-rendered, raw data approach, compared in `concepts/custom-ui-vs-raw-data.md`. How SDK rendering works, including child HWNDs and D3D, is explained in `concepts/custom-ui-architecture.md`. All three guides are linked from the Zoom plugin's `zoom-meeting-sdk-windows` skill.